A credit officer at a regional bank hears from a colleague about a way to give an AI assistant access to Trepp's market information. His bank has no relationship with Trepp, so he wonders whether he can get in at all, and what history stands behind the information.

The tool is TreppMCP, Trepp's connector on the Claude marketplace. Trepp says it brings four decades of trusted commercial real estate and structured finance intelligence to a user's AI. For someone in the officer's position, there is a stated route: people who are not Trepp clients can request access to TreppMCP at https://www.trepp.com/request-more-info-on-treppmcp-claude. His next step is to visit that address and submit the request.